Following a Zoom meeting from a dashboard involves three jobs, and the Zoom plugin's meeting dashboard example in `anthropics/knowledge-work-plugins` gives each one its own route on port 3000. Zoom's event notifications arrive at `POST /webhooks/zoom`, tied to the `webhooks` skill. Fetching and tracking a meeting, the `zoom-rest-api` part, goes through `GET /api/meetings/:id`. Checking where a meeting stands uses `GET /api/meetings/:id/status`. The startup log writes the path parameter as `:id`, while the route definitions name it `:meetingId`.

```javascript
app.get('/api/meetings/:meetingId', async (req, res) => { /* ... */ });
app.post('/webhooks/zoom', async (req, res) => { /* ... */ });
app.get('/api/meetings/:meetingId/status', (req, res) => { /* ... */ });
```